**Seeing where a redirected shell write really lands**

A write can end up on a sensitive file, or outside the working tree, when its path passes through a link. Claude Code 2.1.287 makes such a write state its actual destination and pause until a person responds, including on lines whose target uses `~`. The change applies to shell writes that go through a symlink committed to the repo.